Thirty-five controllers make up the Zoom Meeting SDK's total, and more than half of them exist only on Windows. Of the 35, 20 are Windows-only and sit under `#if defined(WIN32)`, so macOS and Linux apps cannot use them. The remaining 15 work across Windows, macOS and Linux. These counts come from the platform availability summary in the singleton hierarchy guide of the Zoom plugin, a partner-built plugin in Anthropic's knowledge-work-plugins repository.